Seeing `"customer_type": "subscription"` in an export, an analyst at an insurance quoting firm concludes that the report includes colleagues who sign in to Claude Code with claude.ai plans. It does not. In the Claude Code Analytics API, part of the Admin API, `customer_type` is either `api` or `subscription`, and with either value the record describes only usage authenticated against the company's Claude Console organization. A separate field, `subscription_type`, holds the subscription type reported with the usage: `enterprise`, `team`, or `null` when there is none.

```json
{
  "customer_type": "api",
  "subscription_type": null
}
```

Usage from someone signed in with a Pro, Max, Team or Enterprise plan is attributed to their claude.ai organization and is not returned here. For Claude Enterprise organizations, the Claude Enterprise Analytics API reports that activity, using an Analytics API key instead of an Admin API key.